**`/legal-response` and draft review**

The `/legal-response` skill in Anthropic's Legal Productivity Plugin instructs Claude to show the user each draft before proposing that it go out. The instruction reads: "Always present the draft response for user review before suggesting it be sent". The skill also warns that it does not provide legal advice, and that qualified legal professionals should review generated responses before they are sent, especially regulated communications.